The owner of a small landscaping firm on a Team plan hands paperwork tasks to Claude from the office computer and wants to do the same from her phone between job sites. Claude Cowork, where a person describes a task and Claude works on it, covers both. It is available on desktop, web, mobile, and in the Claude in Chrome side panel, on paid plans only: Pro, Max, Ultra, Team, and Enterprise.

Access depends on the surface. Claude Desktop for macOS, Windows, and Linux (beta) offers Cowork on all paid plans and can be downloaded or updated at claude.com/download. Web and Claude Mobile support Pro, Max, Ultra, and Team, with Team in beta, so her phone will work under that beta. On an Enterprise plan, web and mobile become available only when an owner enables them.